A veterinary clinic chain's developer wrote a small notifier for its appointment-reminder plugin. Whenever the automatic check on an upload returns any explanatory text, the notifier emails the authors with the subject "Problem found in your content." Some of those emails describe problems that have nothing to do with what the plugin says.

The notifier reads `reason` on the `content_scan` object in Claude Platform's Plugins API without looking at `status`, and the field has two meanings. When `status` is `completed` and the result is `fail`, `reason` gives the main concern that the content scan found. When `status` is `errored`, the object has no `assessment`, and `reason` explains why the scan itself went wrong, which is not a concern about the files.

The notifier should branch on `status` first and send authors a content complaint only for a `completed` scan that failed.